**Looking up a person through a Zoom Team Chat bot**

A "who is" question such as `/bot who is John Doe?` can be answered by passing it along a chain of skills. The query enters through `zoom-team-chat`, and a large language model labels its intent "find_user". Searching for the user is the job of `zoom-rest-api`, after which the result returns to `zoom-team-chat` for display as user info with a "Send DM" button. In the Zoom plugin of Anthropic's knowledge-work-plugins repository, the Team Chat bot use case titles this example "Find User and Start DM".